An executive assistant starts each morning with two windows open, comparing schedules kept in different systems to find a slot that suits five people. He'd like to know whether this chore can be reduced to one instruction.

At Blank Metal, an AI-native engineering firm, it was. Chief Revenue Officer Elli Rader told Anthropic that the team had been spending at least an hour a day manually cross-referencing a locked-down Microsoft calendar against Google Calendar just to find availability. She replaced that with a calendar automation built in Claude Cowork, Anthropic's product for completing knowledge-work tasks autonomously.

"Now it's a single prompt," Rader said. The team types in who is needed and the name of the client. The automation then puts holds on everyone's calendars and returns a bulleted list of availability that can be pasted into an email.